**Steps to set one group's plugin availability on Claude Enterprise**

To give a user group a different plugin availability from everyone else on Claude Enterprise, start in **Organization settings**. Depending on the layout, plugins are listed on the **Plugins** page or on the **Inventory** tab of **Plugins & skills**. Each plugin's row ends in a menu, where **Default access** represents the organization-wide availability. The item that lets you pick a group and that group's availability is **Group access…**.